**Walkthrough: how a code migration ran at Block with Claude Fable 5**

This describes Block's setup as Bradley Axen, its Head of AI Capabilities, explained it in October 2026. A migration at Block might involve hundreds or thousands of pull requests (PRs, each a proposed code change) across multiple repos and millions of lines of code. Axen said company-wide migrations with AI rarely worked out in 2025, and that frontier models before Claude Fable 5 needed a particularly well-shaped problem. In 2026, AI was a major part of all such migrations at Block.

1. **A person steers.** A human engineer sets the direction. In the past, humans also had to coordinate the work, while models took on one PR or a few at a time.
2. **Fable orchestrates and designs.** Claude Fable 5 coordinates work across many sessions and concentrates on higher-level design: data models, API specs and algorithms.
3. **Worker models carry out tasks.** Fable directs up to dozens of smaller, more cost-effective models, like Opus or Sonnet, which make the actual file edits and run tests.
4. **Progress stays visible.** The whole setup runs on Buzz, Block's open-source collaboration workspace, where humans and AI agents work side by side in shared channels and threads. Axen said Buzz gives great visibility into how the team is progressing.
5. **PRs merge.** In any given migration, Axen said, Block might merge a thousand pull requests that Fable orchestrated.

On cost, Axen reported early results: the orchestrator spent frontier tokens on complex planning at the start, then drove a higher percentage of tokens to the smaller worker models, and quality did not drop.